**AWS, Google or Microsoft: where is the thinking tool loop stable?**

*Our team hasn't picked a cloud yet, and we don't want the choice to cost us Claude tool calling with thinking.*

All three are covered. The Messages API tool loop with thinking, the two-request exchange in which Claude thinks, calls a tool and then answers from the result, is stable on seven platforms:

- Claude API
- Claude Platform on AWS
- Amazon Bedrock
- Amazon Bedrock (bedrock-runtime)
- Claude Models on Google Cloud (Anthropic managed)
- Claude Models on Google Cloud (Google managed)
- Microsoft Foundry

Bedrock and its bedrock-runtime variant are separate entries, as are the Anthropic managed and Google managed Google Cloud offerings, and each one has stable status.